A named idea sets the scope for `/claude-api latency-optimize`, the Claude API subcommand for cutting time per completed task:

```
/claude-api latency-optimize try caching and a smaller model
```

The subcommand says briefly whether each change fits the code and what it can break, then tries it using the metric, percentile and numbers the developer supplied. It brings up a different change in only two cases: the time is spent somewhere the idea cannot reach, or the idea costs money while changes with no added cost move the same part of the wait. Such a mention comes once, after the developer's idea.